**From a demo server to a real one**

How will users sign in? How large can a tool's result be? How long can a call take before it times out? A roughly 50-line JavaScript demo MCP server with one tool is meant to show every piece working, but a real server that gives Claude your product's tools has to be planned with these questions in mind. Authentication, result size limits, and timeouts are all part of what Claude's client supports, which is the basis to plan around.